**Q: I read that Canva's employees favored Claude purely for its technical performance. True?**

That is only part of it. Anthropic's Canva customer story names two key differentiators beyond technical capability: Claude's approachable interface and its communication style. Samantha Garrett, who heads Canva's internal AI Solutions team, described the second as something employees noticed but found hard to define. In her words: "People can't pinpoint it, but Claude has this vibe in the way it responds. The way it communicates leaves you feeling warm afterwards." This is Garrett's account of how Canva employees experienced Claude for Work, and the story does not tie it to a particular Claude model version.